Cleanup code that strips Bundles (named sets of access for Claude) from Slack will meet attachments that it cannot touch. Some are fixed because of the Bundle involved, and others because of who manages the channel or workspace. Both cases trace back to an on-call setup in Claude Tag: attaching or detaching its Bundle is beyond the API, as is altering attachments anywhere that setup manages. The limit applies to the Claude Tag API, which is in beta and available only to Claude Enterprise organizations.